Ingrid leads a firmware team with two instruction files per folder: one shared by all their coding agents and one with notes meant only for Claude. She wants both in every session, but some folders already import or link the shared file, and she worries about duplicates.

In Claude Code v2.1.277 or later, she types `/config` in a terminal session and sets **Project instructions** to `claude-md-and-agents-md`. Claude then reads `CLAUDE.md` and `AGENTS.md` files together, taking each directory's `CLAUDE.md` files first and its `AGENTS.md` after them.

Duplicates are handled for her, because Claude Code skips an `AGENTS.md` that it has already loaded. A folder whose `CLAUDE.md` contains this import, or is a symlink to `AGENTS.md`, doesn't have the shared file read twice:

```markdown
@AGENTS.md
```